# Code review: a Skill cleanup job upgraded to Anthropic Java SDK 2.59.0

The pull request raises the Anthropic Java SDK to 2.59.0 (2026-08-27) but leaves these lines, which use the beta Skills service, as they were. The variable `skill` is a `SkillRetrieveResponse`, and arguments are elided.

```java
log(skill.displayTitle(), skill.latestVersion());
SkillDeleteResponse result = client.beta().skills().delete(...);
```

**Comment 1, blocking: the delete now removes more.** Before 2.59.0 this call was refused while any version of the Skill existed. The release changed it to delete the Skill together with all of its versions. If the job counted on that refusal to spare Skills that still have versions, it needs its own check first. The return type also became `BetaDeletedSkill`.

**Comment 2: the type of `skill`.** `SkillCreateResponse`, `SkillRetrieveResponse` and `SkillListResponse` gave way to one class, `com.anthropic.models.beta.skills.BetaSkill`. Do not confuse it with the older `com.anthropic.models.beta.messages.BetaSkill`. That container skill reference (`skillId()`, `type()`, `version()`) was renamed `BetaContainerSkill` in the same release.

**Comment 3: accessors.** `displayTitle()` became `displayName()`, on `SkillCreateParams` too, and `latestVersion()` became `latestVersionId()`.

```java
log(skill.displayName(), skill.latestVersionId());
BetaDeletedSkill result = client.beta().skills().delete(...);
```

**Comment 4: version handling elsewhere in the job.** The `Version*Response` classes were replaced by `BetaSkillVersion` and `BetaDeletedSkillVersion`. A `BetaSkillVersion` is addressed by its `id()`, which has the form `skver_…`, and the Unix-timestamp `version()` field was removed. Code that looked up versions by timestamp has to use the ID.

**Comment 5: list loops.** `hasMore()` was dropped from `SkillListPageResponse` and `VersionListPageResponse`, so a loop condition cannot call it.